Marisol runs a small pottery studio and sells glazes online. She has noticed that fewer people find her shop through search, and she has heard that AI assistants now answer questions that used to send visitors to websites. She wants one tool that covers both ordinary search and these newer AI-driven results.

On the claude.com marketplace there is a plugin named "SEO & GEO & AEO Optimizer - Automations.app". Its listing says it provides 19 skills, and it groups their purpose into four areas: technical SEO (search engine optimization work on how a site is built), GEO, AEO, and AI search readiness. Because the same plugin addresses classic search optimization alongside readiness for AI search, it matches both of Marisol's concerns. She can find it at https://claude.com/marketplace/plugins/seo-geo-aeo-optimizer-automations-app.